A consultant advising a boutique hotel suspects that AI assistants point travelers to rival properties, but she needs an orderly method before she can recommend anything. The Claude Marketplace listing for the Notra plugin lays out a sequence of steps that fits her problem.

First, she would create buyer personas, meaning profiles of typical customers, such as a couple planning an anniversary weekend. Second, she would test the conversations those personas have with AI assistants. Third, she would see who gets cited instead of the hotel's brand. Last, she would produce content and suggest backlinks, which are links from other sites, in order to change the outcome. Notra's listing describes the workflow in this order: the testing reveals which names appear in the brand's place, and the content and backlink suggestions come afterward as the response.